The head of data at a private equity firm has a familiar complaint. Contact history sits in the CRM, holdings sit in a portfolio system, and financials, filings, and deal documents are scattered elsewhere. She wants a tool that can draw on all of it together.

Hebbia, a financial services AI platform powered by Claude, addresses this with a capability it calls the knowledge graph, which connects a firm's structured and unstructured data. The kinds of data named for it are CRM, portfolio, financials, filings, and documents, which covers each of the places she listed. On breadth of connections, Hebbia's Claude Marketplace listing claims that "Hebbia has the largest set of financial data integrations on the market." That statement is the listing's own claim about the product.